Two engineers at a logistics firm share the same Claude Code settings, which name Sonnet as the model Claude consults. Dana wants Opus in that role for one tricky migration, without editing a file. On Luis's machine no model is ever consulted, whatever the settings say.

Both cases involve overrides of `advisorModel`, the key that picks which model answers when Claude calls the advisor tool. Dana starts Claude Code with the `--advisor` flag, which takes precedence over the key for that one session.

Luis should check his environment for `CLAUDE_CODE_DISABLE_ADVISOR_TOOL`. That variable turns the advisor off, and no value of `advisorModel` can turn it back on, so the variable is what he has to remove. The advisor is deprecated and turns off starting in January 2027.